A technical writer, Anselm, types `/plugin` in a Claude Code session, picks a plugin in the interactive panel, and is refused. His team's notes list `Plugin "<name>" is blocked by your organization's policy and cannot be installed`, but his wording differs, so he wonders whether it's a different fault.

It's the same kind of block. Installing from `/plugin` can show other forms of the policy message, such as:

```text
Plugin "<name>" is blocked by your organization's policy and can't be installed
Can't install "<name>": dependency "<dep>" is blocked by your organization's policy
```

Both point to managed settings, the configuration his organization deploys to restrict plugins. The second form names a dependency, `<dep>`, as the blocked item. Either way, Anselm takes the exact line to his administrator.